**Tracing distributed Claude Meetings notes to their run and project**

A record of notes distribution can be tied back to its meeting in two ways when reading `GET /v1/compliance/activities` in the Claude API. The Claude Meetings assistant writes a meeting's notes to a Claude project, and that project's tagged ID, which looks like "claude_proj_01HX...", matches the project named on the meeting's other records; it is stored in `claude_project_id`. The particular assistant run that the notes belong to has its own tagged ID, like "mtas_01HX...", stored in `meeting_assistant_id`. Both fields are on the `meeting_notes_distributed` activity.